**Q: Client side, MCP 2026-07-28. Got `InputRequiredResult`, user filled in the form. Now what?**

Retry the original request with a new JSON-RPC `id`. In Model Context Protocol (MCP) version 2026-07-28, the retry's `params` carry the user's answers in `inputResponses`. If the server included a `requestState` in its `InputRequiredResult`, echo back that exact value.

Here the first `tools/call` used `"id": 1`, so the retry uses `"id": 2` (`_meta` is omitted for brevity):

```json
{
  "jsonrpc": "2.0",
  "id": 2,
  "method": "tools/call",
  "params": {
    "name": "bookVacation",
    "arguments": {
      "outboundFlight": "EX101",
      "returnFlight": "EX102",
      "hotelId": "beachfront-hotel"
    },
    "inputResponses": {
      "bookingConfirmation": {
        "action": "accept",
        "content": { "confirmBooking": true }
      }
    },
    "requestState": "opaque-string-from-the-server"
  }
}
```

The server continues processing with the new information and returns its final result.